Anthropic's guide "Using LLMs to secure source code" (May 27, 2026) cites an offensive-security team that built a harness giving its agent a test bed. The harness had a simple verification rule: a finding is a true positive only if the agent can build a proof of concept (PoC) and run it on the test bed. After six weeks, the team's assessment was that "the biggest efficacy lever has been giving the model test beds, live systems, and running the PoCs."